Yuki edits a regional food magazine and has just created a Claude project for freelancer briefs. On her laptop sit a style guide as a PDF, a Word template, a CSV of reader survey data and three articles she considers ideal. She wants to know where these go and which ones are worth including.

They belong in the project's knowledge base, where documents that Claude should reference are uploaded. It appears on the right side of the project's main page, under "Context" or "Files." Clicking "Add" or "+" there adds content, and supported types include PDF, DOCX, CSV, TXT and HTML. Good uploads are reference documents (brand guidelines, style guides, templates), background materials (research reports, meeting notes, requirements docs), examples of work for Claude to emulate, and technical documentation or specifications. All of Yuki's files fit one of those groups.